`anthropic-ratelimit-tokens-limit`, `anthropic-ratelimit-tokens-remaining` and `anthropic-ratelimit-tokens-reset` are Claude API response headers that display values for the most restrictive limit currently in effect. If the workspace per-minute token limit has been exceeded, for instance, they contain that workspace limit's values. If workspace limits do not apply, they return the total tokens remaining, where total is the sum of input and output tokens.